While sketching one admin tool for a music-streaming company, a developer draws a single screen with tabs for people, groups, workspaces and keys. She assumes that every tab applies both to the engineers' Claude Console organization, used for building with the Claude API, and to the Claude Enterprise organization where staff use claude.ai.

The Admin API does serve both kinds of organization, but what it manages differs:

| Organization | Objects the Admin API manages |
|---|---|
| Claude Console | Members, workspaces, Developer API keys |
| Claude Enterprise | Members, groups |

Members appear on both sides. Workspaces and Developer API keys belong to the Claude Console view, and groups belong to the Claude Enterprise view. Her tool should therefore pick its tabs according to the kind of organization selected, and it needs an admin credential, an Admin API key or token, before making any call.